**Q: I'm new to the Affinity plugin for Claude. Which of its tools deal with companies and people, and is there anything about me as the user?**

Six tools in the Affinity plugin for Claude cover that ground. Companies and people each have a matching pair: `get_company_info` and `get_company_list_entries` for companies, and `get_person_info` and `get_person_list_entries` for people. The tool named for the user is `get_current_user`. The sixth is `get_relationship_strengths`. The Affinity listing in the Claude marketplace also says that every relationship scored by the user's firm is available directly in the conversation. All six names carry the `get_` prefix.